Take the assistant's last reply, add the input appended after it, and the total approximates what the next request in a healthy Claude API conversation loop should write to the prompt cache. Everything earlier is already covered by a cache hit, and write billing begins only beyond the highest hit. The number to compare against this estimate is `cache_creation_input_tokens` in the response's `usage` object, which should track the size of the newest turn rather than the length of the full conversation.